Four years from breach for a written contract (CCP § 337) and two years from breach for an oral one (CCP § 339) are approximate California limitation periods that a student's date can be checked against. Fraud runs roughly three years from discovery under CCP § 338(d), while personal injury runs roughly two years from the injury under CCP § 335.1, where the discovery rule complicates matters. All four rough figures are entries in the California plausibility bands of Anthropic's legal-clinic plugin.